**What read-only mode does in Claude Tag**

Read-only mode is the Claude Tag option for stopping most manual changes to the settings of Claude in Slack. It matters to Claude Enterprise organizations that use the beta Claude Tag API, because the later change to a setting wins wherever it originates. A person editing in claude.ai or Slack can therefore override a value that an API request set earlier. The coverage of read-only mode is "most" and not "all", so some manual changes remain possible while it is in use.